The close-date check belongs to the cleanup checklist of `crm-autopilot`, a skill in Anthropic's small-business plugin. It flags a deal when the latest email or meeting references a revised timeline that conflicts with `closedate`, HubSpot's close-date field. Typical evidence is a phrase like "pushing to Q3," "we'll sign by end of month," or "delayed until next quarter." The skill tells Claude to propose an updated date and show it as current → proposed.